A credit analyst has been handed an unfamiliar company and a short deadline. She needs to locate its stock, read an overview and then look at what the company has filed. Before starting, she checks whether one Claude plugin has tools for both halves of the job.

The Aiera plugin, listed in the Claude marketplace with access to Aiera's financial data APIs, has two tools for each. Equities, meaning shares in companies, are covered by these:

```
find_equities
get_equity_summaries
```

Filings are covered by these:

```
find_filings
get_filing
```

In each pair one name begins with "find" and the other with "get". The exact names differ slightly in form: the equity tool is plural, `get_equity_summaries`, while the filing tool is singular, `get_filing`. Filings are also among the data types that the Aiera plugin's description names outright, alongside live events and company publications.